`exclude_deleted_users` is an optional boolean on `GET /v1/organizations/analytics/user_cost_report`, the legacy per-user cost report for Claude Enterprise plans, and it defaults to false. When it is true, rows for users marked `deleted: true` are omitted. A page may then contain fewer rows than `limit`, so a client should check `has_more` and pass `next_page` forward as usual when paginating.

```http
GET /v1/organizations/analytics/user_cost_report?starting_at=2026-03-01T00:00:00Z&exclude_deleted_users=true
```